Spans created inside a self-hosted sandbox for Managed Agents have to leave it over the network, so the sandbox must be allowed to reach your observability platform or OpenTelemetry Collector. They also have to be created in the right place. The process to instrument with Anthropic SDK tracing is the one running the component that executes tools and sends requests on the sandbox side. That component, which emits these spans in the Python, TypeScript, and Go SDKs, is the environment worker.